**Settings say "Act on its own", so why isn't PR Steward acting that way?**

*I've never touched the page. It already shows Act on its own, so I figured that was my active default everywhere.*

What the page displays and what PR Steward does differ until you make a choice. Before you pick an option under **PR Steward** in **Settings > Code** on claude.ai, the page shows **Act on its own** as selected. During that time, though, PR Steward (the agent that works on GitHub pull requests you open) follows each repository's own setting.

Once you actually choose **Act on its own**, PR Steward starts on each eligible pull request, even in repositories that an Owner or Claude Ship admin set to **Manual**.